**Q: Subject pattern vs. Advanced match options on a Linked billing app: what are they for, and how strict should I be?**

Both decide which tokens count as your app. The **Subject pattern** is compared with the `sub` claim in your back end's tokens. **Advanced match options** let you set conditions on claims instead. You'll find them on the **Client authentication** tab of your Linked billing (beta) app in the Claude Console.

Be as strict as your back end permits. `auth.claude.com`, Anthropic's authorization server, accepts any token from your identity provider that satisfies these settings. If a staging job or an unrelated service gets tokens from the same issuer and they match a loose pattern, those tokens are accepted too.